**Q: Do custom subagents in Claude Code see `CLAUDE.md`? One of mine keeps breaking our project conventions.**

They do by default. A custom subagent loads `CLAUDE.md` the same way the main conversation does, unless its definition sets `omitClaudeMd`. Open the agent's file and look for that field. If it is there, remove it.

If the field is absent and the subagent still ignores the conventions, write the critical instructions into the body of the agent file. That body becomes the agent's system prompt.

This applies to custom subagents only. The built-in Explore and Plan agents skip `CLAUDE.md` at startup, and for those you restate the instruction in your delegating prompt.